Claude Fable is an exception in the setup of zero data retention (ZDR) for end customers, the customers your company serves, on Amazon Bedrock. The setup normally sets the account's retention mode to `none`, so that models that would store requests or responses are blocked. That mode can block Claude Fable. For an AWS account or project that serves Claude Fable, keep the mode as it is and contact your Anthropic account team.